For an MCP server or gateway to verify agent tokens from a self-hosted Claude Managed Agents server, the public keys have to be online at the issuer's hostname. What goes at that hostname's root is a directory, `issuer-files`, delivered as `application/json`, with the keys in its `.well-known/` subdirectory. The subcommand that generates it is `export-issuer`:

```bash
CMA_AGENT_IDENTITY__ISSUER=https://agents.example.com \
CMA_AGENT_IDENTITY__KEY_FILE=./agent-identity/signing-key.pem \
  ./cma-server export-issuer -out issuer-files
```